Claude for Teachers for schools and districts puts account management in the hands of the school or district's own administrators. They add and remove staff, set policies, and see adoption across schools. Qualified U.S. K-12 schools and districts also receive Anthropic's suite of Enterprise features, like role-based access control and single sign-on.